**Hook visibility in the Claude Agent SDK (Python)**

A hook, a Python callback that the Claude Agent SDK fires on lifecycle events, is invisible to the model: the model does not know that it exists. A tool is the opposite, since it appears in the model's tool list and the model is therefore aware of it. A hidden hook can still affect what the model reads. In the Agent SDK workshop's guided demo, a `UserPromptSubmit` hook returns `additionalContext`, which the SDK weaves into the system context, so the model sees the saved memories while the hook itself stays out of its view.